**Alerting on refunds that didn't go through**

Yuki is the on-call engineer for a code review service. After a refusal, the service retries on a fallback model with a refund code, and failures to get the refund land in one undifferentiated "other" bucket. She wants a separate counter for each cause.

The beta Claude Messages API (POST `/v1/messages`) makes that practical. When a `fallback_credit_token` (the code that refunds a retry's cache-miss cost) yields `usage.fallback_credit.status` of `type: "not_applied"`, the `reason` field comes from a closed enum of twelve values:

`body_mismatch`, `continuation_excluded`, `continuation_only`, `expired`, `invalid_target_model`, `not_enabled`, `reprice_unavailable`, `temporarily_unavailable`, `variant_fields_present`, `wrong_organization`, `wrong_platform`, `wrong_workspace`.

Additions to this vocabulary arrive as deliberate schema updates, so Yuki can define one counter per value. Batch items ignore the token and carry no outcome object, so her counters apply only to non-batch requests.